**If I archive an MCP tunnel, its hostname goes back into the pool, doesn't it? Could I, or someone else, end up with it later?**

There is no return to a pool. The hostname that Anthropic assigns to an MCP tunnel, shown in the `domain` field of the `BetaOrganizationTunnel` object in the beta Claude Admin API, is globally unique and never reused. That holds even after the tunnel has been archived: archiving retires the hostname, and it is never re-allocated.

So a value such as `a1b2c3d4.tunnel.anthropic.com` will not pass to another organization, and you cannot get it back either. Any later tunnel of yours will have a different `domain`.